# Questions and answers: what `settings.json` and `.mcp.json` each handle in Claude Code

**Can I list MCP servers under `mcpServers` in `settings.json`?**
No. Claude Code does not read that key from `settings.json`, so the servers never appear. A project server is defined in `.mcp.json` at the repository root. For a user-scoped server, run:

```bash
claude mcp add --scope user
```

**My server starts from the repository root but not from other directories. Why?**
Look for a relative file path in the server's `command` or `args`. Local scripts should be given absolute paths. Names such as `npx` and `uvx` work unchanged when the executables are on your `PATH`.

**The server starts, but an environment variable it needs is missing. Where do I set it?**
Set it in the `env` of that server's own `.mcp.json` entry. Without it, a stdio server gets only what Claude Code passes along, which is Claude Code's environment with the variables it strips from subprocesses removed. The per-server `env` depends neither on the environment Claude Code was launched from nor on workspace trust.

**I wrote a script to remove temporary files when I finish working. Why does it never run?**
Claude Code runs cleanup logic at session end only through a hook, an action tied to an event, and the event here is `SessionEnd`. Add a `SessionEnd` hook in `settings.json`, then run `/hooks` to confirm that it is among the active hook configurations.